Late in the month, a real estate listing writer stops producing text. Support staff ask the affected agencies to raise their spending limits, and the developer tries rerouting the requests to the company's own bill. Neither step changes the response: 429 `enforced_spend_limit_reached`.

The product uses linked billing, the beta Claude Platform OAuth feature that lets an agency's Claude organization pay for its requests. This error, however, concerns the developer's own organization, which has hit the monthly spend cap of its usage tier. The cap that an agency sets for the app plays no part, so no agency can clear the error.

Resending doesn't work either, even when the request is one that the developer's organization pays for. Two options remain: request a higher monthly spend cap for the organization, or wait for the next month to begin in UTC.